An advisor who names a topic for a meeting but has no research platform connected hears about the gap once, in chat: this is where a platform such as Capital Group's would be read, and none is connected. If the advisor has already said they don't have it, the point isn't raised. The document itself carries no line saying research is missing, and the topic becomes a talking point drawn from the household's own sources and the advisor's question. Claude gets these instructions from `/pre-meeting` in Anthropic's Claude for Financial Advisors plugin.